Digests identify the three artifacts in a Claude Enterprise MCP tunnel release (the Helm chart and two images), and each digest starts with `sha256:`. For verification, copy all three, plus the chart version, from the MCP tunnel releases page. The registry is the wrong place to get them, since older signed releases pass the signature check too. The releases page also gives the new value for cosign's `--certificate-identity-regexp` option if the signing identity changes.